`workflow_run.error` is the Claude Managed Agents (beta) event that reports a refused or failing dynamic workflow. When the server refuses a workflow at the start, this event arrives and no run exists. After the start, it precedes two endings. Going over one of the server's other workflow limits, beyond those on threads, lifetime and open runs, ends the run with `result.error.type: "unknown_error"`. Breaking a rule for workflows that is not a limit ends it with `result.error.type: "program_error"`.